# Infrastructure Review: Questions Before Approving Self-Hosted Agent Memory

An infrastructure group is asked to run Claude Managed Agents sessions on a `self_hosted` environment with memory stores (public beta), the persistent text-file collections that agents carry between sessions. These are the reviewers' questions and the answers.

**Is the feature offered where we run?**
Self-hosted environments support it, with two exceptions: those on Claude Platform on AWS and those on Claude Models on Google Cloud (Anthropic managed) have no memory stores.

**Do application teams attach stores differently?**
No. A store goes in `resources[]` when the session is created, as on a cloud environment. Note that `memory_store` is the sole resource type a self-hosted environment accepts.

**Which process puts the files on our host?**
The SDK worker, `EnvironmentWorker`, available in Python, TypeScript and Go. It downloads each attached store to `/mnt/memory/<store-name>/` and reconciles that directory with the store on an interval. The `ant` CLI worker does not mount stores, so it can't serve these sessions' memory.

**Will two sessions see each other's notes immediately?**
They won't. The directory is a synced local copy, not a live mount, and a write reaches other sessions only once it has synced.

**Who wins a disagreement?**
The store does. When the local copy conflicts with it, the conflict resolves in favor of the store.

**How strong is `access: "read_only"`?**
A cloud sandbox enforces it in the filesystem, where the mount itself is read-only. A self-hosted sandbox enforces it through the worker's `write` and `edit` tools and through the upload path. A `bash` command can therefore still alter the local copy.